Someone who wants YouTube channel analytics inside Claude, with tools designed for video, can find a read-only option in the Claude marketplace. The analytics come through Windsor.ai, which is also the developer that made the plugin. It is listed under the name Windsor.ai for YouTube & Video.